# How to prepare a pull request for review in anthropic-sdk-php

The REVIEW.md file of the Anthropic SDK for PHP lists issues that reviewers report as "Important". These steps avoid several of them.

1. **List the public surface.** Put every new public name, parameter or option in the pull request (PR) description. An unlisted one is reported.
2. **Check the case of new names.** In new hand-written public PascalCase and camelCase names, write an initialism in capitals, as in `APIKey` and `UserID`, unless it starts a camelCase name. A product name that isn't an initialism keeps its capitals, as in `GitLab`. A name, parameter or option that overrides or implements an existing one, or is the same option on another client, is exempt.
3. **Follow `CLAUDE.md`.** Reviewers report a violation and quote the rule.
4. **Switch the feature off.** A behavior change that still applies with the PR's feature disabled is reported.
5. **Test each behavior change.** It needs a test that fails before the change and passes after it. A hand-written list of fields, variants or names that generated code also carries needs a tripwire test when a missed member would cause a bug.
6. **Put tests in the right file.** A class that already has a test file does not get a new one. A class under `src/Lib/<Area>/` with no test file gets one under `tests/Lib/<Area>/`.
7. **Fix every copy.** A fix made to one copy of logic that exists more than once is reported.
8. **Trim comments.** Remove a comment that restates the code, and keep a comment on a non-public symbol within three lines.